Some tools that Claude calls need no execution code from the developer, because Anthropic runs them and the results come back directly. `code_execution`, `tool_search`, `web_fetch`, and `web_search` all work this way, and the Claude API calls them server tools. Direct delivery holds unless the call shares a group of parallel tool calls with one of the application's own client tools.